The allowlist rule for Security posture fires when an attestation is recorded, changed, saved again, or cleared by any actor that is neither a listed `user_actor` nor a `system_actor`:

```sql
type == "org_security_control_attestation_updated"
AND actor.type != "system_actor"
AND NOT (actor.type == "user_actor" AND actor.user_id IN allowed_user_ids)
```

`allowed_user_ids` lives in your security information and event management (SIEM) system and holds the `user_id` values of the people who manage attestations. Key it on `actor.user_id`, because `actor.email_address` in the Compliance API Activity Feed is the address the person had when the activity was recorded.